**From operating system to install command**

Linux, macOS and Windows Subsystem for Linux (WSL) on Windows share one script. Macs can alternatively use Homebrew, and Go 1.26.11 or later can build from source into `$(go env GOPATH)/bin`, which needs adding to `PATH` if absent. A sign-in made inside WSL is found by code that also runs inside WSL, so keep both there. Each route installs the `ant` CLI, which ships a worker for Claude Managed Agents self-hosted sandboxes (beta).

```bash
# choose one
curl -fsSL https://platform.claude.com/install/ant.sh | sh
brew install anthropics/tap/ant
go install github.com/anthropics/anthropic-cli/v2/cmd/ant@latest

# after go install, if needed
export PATH="$PATH:$(go env GOPATH)/bin"

ant --version
```